**`claude self-hosted-runner --remove-session-state`**

`--remove-session-state` is a flag of the `claude self-hosted-runner` command, added in Claude Code 2.1.268 (September 10, 2026). With the flag on, the runner deleted each session's per-session directories under `<base-dir>/_sessions/` when that session ended. The flag was off by default, so this deletion happened only when an operator asked for it.

```
claude self-hosted-runner --remove-session-state
```